A term as short as 30 days, in place of a 1- or 3-year lock-in, is what Archera says a customer can get while still receiving committed-rate savings on cloud usage. The commitment itself is a standard cloud commitment, with Archera standing behind it. Archera, whose connector is listed in the Claude marketplace, calls this offering Guaranteed Commitments and presents it as the feature that sets its platform apart.